A seafood wholesaler's cluster mixes two kinds of Linux nodes, some x86-64 and some 64-bit Arm. Out of caution, its developer restricted the containers that connect Claude to the catch-pricing tools to the x86-64 nodes, and those nodes are now crowded.

Image availability does not call for that restriction with release 3.0.0 of the Claude Enterprise MCP tunnel stack. Released on December 15, 2026, it provided both of its images for two platforms:

- `linux/amd64`
- `linux/arm64`

The images were the proxy `tunnel-gateway` `v1.0.0`, which also ran the setup component, and the tunnel client `tunnel-client` `v0.4.9`. The two platforms correspond to the wholesaler's two node types. No other platform was listed for that release. The release should be verified before it is deployed, on Helm or on Docker Compose.